Claude Meetings, Anthropic's beta for adding Claude to video calls, was announced on November 12, 2026 with partner work under way. Anthropic said it was working with partners like Gong, Attention, Granola, Fireflies.ai, Otter and Plaud, so that users would soon be able to send a meeting's transcript to the tools their team already uses.